`/ship`, the Claude Code command that commits, pushes, and opens a pull request, has extra requirements in a terminal when the Claude Code sandbox is on. For GitHub, use an HTTPS remote. For GitLab, Bitbucket, and Azure DevOps, use both the auto permission mode and an HTTPS remote. On those three hosts, an admin's locked domain list can also stop the push.